**Hook logic that belongs inside your application**

Some hook logic is specific to one application, needs to hand back a structured decision, or has to integrate with code running in the same process. In the Claude Agent SDK, those three needs point to programmatic hooks, which are callbacks supplied to `query()` through the `hooks` option. Filesystem hooks in `settings.json` serve a different purpose, sharing hooks with the Claude Code CLI, and both kinds run side by side. In TypeScript, where `auditBash` is your callback function:

```typescript
options: {
  hooks: {
    PreToolUse: [{ matcher: "Bash", hooks: [auditBash] }]
  }
}
```